What happens when an organization that is invoiced through Anthropic sales uses more of the Claude API than its plan includes? The usage past the included amount is billed as usual. The included amount here comes from a Claude Max, Ultra or Team plan that the organization's Claude Console account is linked to, and it goes by the name monthly API credits.